An agent that only edits local code may have no use for fetching web pages. In the Claude Managed Agents beta, that one tool is disabled with `{"name": "web_fetch", "enabled": false}`, and search is disabled the same way with `{"name": "web_search", "enabled": false}`. These objects go in a list named `configs`. The toolset-wide default is set separately, for instance `"default_config": {"permission_policy": {"type": "auto"}}`. Both settings live on the `agent_toolset_20260401` entry, which is placed in the agent's `tools` array, where the limit is 256 entries.